Catching unusual spikes, finding the features that use the most minutes, encouraging efficient meetings and spotting inactive participants are four aims for a team managing its Zoom SDK costs. Each has a matching practice: "Monitor daily usage" with alerts, "Track by use case", "Optimize session duration" and "Review participant patterns". Together they form the Cost Optimization list in the Zoom plugin's minutes-calculation guide, in the GitHub repository anthropics/knowledge-work-plugins.